**Capping CPU, memory and disk for Claude's shell commands**

Commands that Claude requests through the bash tool execute in a shell process owned by the application, and they are to be handled as untrusted input. Besides isolating that session in a container or virtual machine, the application should bound how much CPU, memory and disk the shell process can consume. These bounds are resource limits, and an example of a way to set them is `ulimit`.